"ZoomVideo is not defined" and "WebVideoSDK is not defined" are errors from Zoom Video SDK web apps that mean the SDK's global object is not available. The Zoom plugin's Video SDK troubleshooting guide gives two causes. A network or an ad blocker may be blocking the `source.zoom.us` CDN, or an ES module may be loading before the SDK script does.